**Enterprise Admin API key for the Claude Tag API: who creates it and where**

The Enterprise Admin API key is the credential accepted by the Claude Tag API, the beta API that manages Claude Tag in Slack for Claude Enterprise organizations. The organization's primary owner creates it in claude.ai, on the API settings page found under **Organization settings > API**. That page's address is https://claude.ai/admin-settings/api-access. The Claude Console is the wrong place to make this key: keys created there don't work with the Claude Tag API.